One client of a parcel-locker company is set up differently from the other 200. All of them use a feature that categorizes fault reports with Claude, but this retail chain stores its own safety data and reviews its own Safety Cases. The developer was about to add it to the common identifier that everyone else uses.

The feature is a non-promptable offering on Claude Platform, and the company offers Enterprise Frontier Safeguards (EFS) with it. In that setting, end customers (the company's own customers) who store their own safety data and review their own Safety Cases face two requirements. First, they must be eligible for EFS, which the other clients don't need to be. Second, the shared user profile marked as non-promptable can't cover them. The developer confirms the chain's eligibility and creates a separate user profile for it, repeating both steps for any similar client.